Some outside services issue access tokens in exchange for a signed JWT, as in RFC 7523. Claude Tag supports this: it exchanges the JWT at the HTTPS URL in `token_endpoint` and sends the resulting token. The `aud`, `iss`, `scope` and `sub` claims come from the fields `audience`, `issuer`, `scope` and `subject`. Setting `scope` or `subject` to null leaves that claim out. The Bundle credential type is `oauth2_jwt_bearer`, updated through the Claude API's beta Update Bundle Credential endpoint.

```json
{
  "auth": {
    "type": "oauth2_jwt_bearer",
    "private_key": "<RSA private key in PEM format>",
    "scope": null
  }
}
```